**Life of a Sentry triage deployment, in order**

This timeline follows the Sentry triage quickstart for Claude Managed Agents, at `managed-agents/sentry` in anthropics/claude-quickstarts, from install to removal.

**Setup.** The code needs `anthropic` 2.0.0 or later. Running `./start.sh` installs or updates the Claude Code Sentry plugin, writes `.claude/settings.json` to enable it at project scope, and starts the guided setup. The setup checklist, mental model, gotchas and debugging notes are in `skill.md`.

**Each scheduled session.** An Anthropic vault credential stores the access and refresh tokens for Sentry's MCP server. Before the session connects, Anthropic re-resolves it and, if the access token has expired, trades the refresh token at the token endpoint that the credential records. While that succeeds, nobody needs to act.

**After an agent update.** When `ant apply` has published a new agent version, open the Managed Agents Console and confirm that the four Sentry MCP tools are still enabled with **always allow** and that the others remain disabled. Nobody is present in a scheduled run to answer an `always_ask` prompt, so a permission that drifts back to the platform default parks the session and no report is written.

**When refresh stops working.** Take the vault ID from `claude-lock.json`, under `./vaults/sentry-triage.yaml`, and replace the credential:

```bash
ant beta:vaults:credentials list --vault-id <vault-id>
ant beta:vaults:credentials archive --vault-id <vault-id> --credential-id <credential-id>
./agents/setup.sh
```

With no active credential left for the MCP URL, `setup.sh` opens the browser again.

**Removal.** `teardown.py` archives everything, deletes `claude-lock.json` and clears the deployment ID from `.env`.